**When a Claude Code key does nothing in user or project settings**

A developer who adds a key to a user or project settings file and sees no change in Claude Code should check the key's scope. Most keys are accepted in any scope, but a small number, among them certain permission and plugin controls, count only when they come from managed settings, the tier an organization controls through server-managed or endpoint-managed delivery. Such keys are called managed-only settings, and they have to be set in managed settings to take effect.